Most scopes want only a subset of records, such as open work orders rather than all work orders, and dropping the rest early keeps a Zap (Zapier's standing, event-driven automation) cheaper. Each action step on each record that passes through counts as a billable task, and a run that is filtered out costs less than a full one. For that reason `use-zapier.md`, from the build-connector skill in Anthropic's Small Business plugin, puts a Filter by Zapier step right after the trigger and ahead of any task-costing action, set to the scope's narrowest condition, and ranks it as the largest influence on the monthly bill.